**Q: I'm new to this. What are the basic project and task tools called in the Asana connector for Claude, and is there one for editing a task?**

The Asana connector, which the Claude marketplace lists for linking Claude to Asana, names these project and task tools:

```
get_project
get_projects
get_task
get_tasks
update_task
```

For editing, the name to know is `update_task`, the one tool among the fifteen shown on the listing whose name starts with `update`. The other four come in singular and plural pairs: `get_project` with `get_projects` for projects, and `get_task` with `get_tasks` for tasks. Each of the five appears as its own entry in the connector's tool list.